**Finished reviewing the business rules with `modernize-review`. What do I run now?**

In the code-modernization plugin for Claude Code, the next command is the brief, with `$system` replaced by your system's name:

```
/code-modernization:modernize-brief $system
```

If the brief already exists and any rule changed in the review, run it again. When the plan is already approved, the next step is instead the brief's next build command. The `modernize-review` command tells Claude to name the next command at the end, after explaining that rules marked wrong or needing discussion are not settled and that the brief lists them as open questions.